**Questions and answers: Claude Cowork training at Airtree**

Airtree is a venture capital firm backing founders in Australia and New Zealand. These answers come from Partner Jackie Vullinghs's interview with Anthropic about Claude Cowork, a product offering Claude's agentic capabilities for non-technical knowledge work.

*What must Airtree's Cowork users complete?*
All of them complete training on responsible AI use. Support continues beyond that, since the firm's IT and Security Manager gives ongoing guidance to ensure Airtree meets its obligations to protect sensitive data.

*How did the team learn the product itself?*
Airtree's Data Lead built a one-hour course tailored to different functions. It started with the basics, moved to connecting tools the team already used, and built up to creating Skills, which staff use to automate routine tasks.

*Is Airtree's onboarding course available to outsiders?*
Yes. The firm published its internal Claude Cowork onboarding course through its Open Source VC library so any team could use it.

*Why would a fund give away internal material?*
Vullinghs said Open Source VC is built on the idea that whatever helps founders shortcut company-building firsts is worth sharing openly.

*How many times was it downloaded, and by whom?*
The count stood at 700-plus at the time of the interview, according to Vullinghs. Downloads came from individuals at startups, scaleups, other funds, legal firms and huge enterprise companies.

*What did Vullinghs conclude from that mix?*
Vullinghs called it "a useful reminder that the desire to get up to speed on these tools cuts across company stage, sector, and roles."